**Seeing what a region has retired**

Keys and buckets that a region has retired for Claude on Google Cloud's Agent Platform are reported by the beta Get Google-Managed Project Data Controls endpoint of the Claude API, for disabled controls as well as enabled ones. Each key record gives the retiring `region`, the `external_key_id`, and an RFC 3339 `expires_at` marking when the record is removed. Each bucket record gives `region`, `bucket_name`, the holding project's `project_number`, and `expires_at`. Both lists put the earliest `expires_at` at the top. Look for keys in `retired_keys` inside `cmek`, and for buckets in `retired_buckets` inside `storage`.